Before his ad for a handmade standing desk goes live on Reddit, a copywriter named Idris wants a second look. The headline makes a bold promise, and he is unsure whether the wording fits the platform's rules.

The Reddit Ads Optimizer – Automations.app plugin, which can be added to Claude from the Claude marketplace, includes a skill named reddit-ads-ads-policy. According to the plugin's listing, this skill reviews four things about Reddit paid ads against official policy: the copy, the claims, the audience context and the disclosures.

For Idris, the headline counts as copy and the promise inside it counts as a claim, so both are within what the skill checks. The audience context of the desk ad and any disclosure it carries are covered by the same review. Official policy is the standard used for the comparison. The skill is one of nine that the listing describes as read-only.